Someone looking for the `ant` release that first included the models `claude-opus-5-6` and `claude-sonnet-5-6` will find them in the one dated 2026-12-21. That update to Anthropic's command-line tool also brought Academy enrollments, thinking titles in beta, and `schema_enforcement_failed` as a possible stop reason for a response. Its version number was 2.23.0.